Suppose Claude's turn contains a click on a search box, some typing, and a key press, all from `computer_toolset_20260801` on the Claude API. The click throws. My instinct is best effort: carry on with the typing and the key press anyway. Reasonable?

Don't run them. Several computer actions in one turn form a batch action, which you execute in the order given, stopping at the first failure. Claude planned the typing on the assumption that the click had worked, and that assumption no longer holds. Skipping applies to execution only: all three calls still receive a `tool_result`, the failed one describing the error and the other two marked as not executed. If your loop can manage just one action per round trip, set `disable_parallel_tool_use` to `true` in `tool_choice`.